**Onboarding note: our Python agent, the tool runner, and refusal fallback**

Welcome. Our agent streams from Claude through the Python SDK with `BetaRefusalFallbackMiddleware`, which is in beta. When a request ends in `stop_reason: "refusal"`, it retries on the next model in our list. Three parts of the code look odd until you know the reasons.

**The tool runner's thread is off.** The tool runner uses a message thread unless told otherwise. A thread keeps one model, while the middleware changes `model` and leaves `thread` in place. With the thread on, the retry of a continue request fails with `thread_fingerprint_mismatch`. The same rule covers hand-written calls: don't set `thread` on anything that goes through the middleware.

**The stream reader has no reconnect logic for fallbacks.** The fallback model's events are added to the stream that we already have open. We get exactly one `message_start`, a `fallback` block at each handover, and `usage.iterations` in the last `message_delta`. If the refusal allows it, the new model picks up the partial output. Should the API reject that form, the middleware sends the retry one time without it.

**We filter some turns ourselves.** Python's middleware strips `fallback` blocks from the history and nothing else, as TypeScript's and Ruby's do. After a fallback partway through a stream, our filter drops these blocks when they sit before the turn's last `fallback` block:

- thinking blocks
- `connector_text`
- every `tool_use`
- each `server_tool_use` that has no result

If you come from C#, Go, or Java, you have never written this filter, because the middleware in those SDKs removes those four kinds of block on its own.